The communications manager at a consulting firm has just recorded an hour-long conversation with the chief executive and has the transcript. He needs it to become a published opinion piece, and for two other posts he has only a few bullet points. Copy.ai, a go-to-market AI platform, handles this through long-form content generation, meaning the writing of longer pieces. According to Anthropic's case study on the company, Claude powers the creation of blog posts, articles and thought leadership pieces on Copy.ai. The starting material can be an interview transcript or a brief outline. His transcript fits the first kind of input and his bullet points fit the second, and the opinion piece and posts are among the output types that the case study names.